An agent on the Claude Messages API may already use server-side fallback, programmatic tool calling, the MCP connector, server tools or the `thread` field. Each of these comes with limits once the application starts replying to slow tool calls with `status: "running"` and sending results later, the feature known as async tools. One related rule concerns the calls themselves: those to server tools or MCP connector tools, and those made by Claude's code, can't be async.